**Building a model picker that reads capabilities from the API**

Consider an internal dashboard where staff choose between Claude Opus 5.6 and Claude Sonnet 5.6, with each model's capabilities and limits displayed next to its name. The developer wants those details fetched by the dashboard's code. Claude Platform offers this through the Models API, which answers programmatic queries about what a model supports and what its limits are. Instructions for calling it live at https://platform.claude.com/docs/en/api/models/list.